**Why a product shouldn't switch production OAuth apps**

Suppose a team registers a new OAuth app in the Claude Console and points its product at it after customers have already linked their Claude organizations to the old one. The existing connections won't work with the new app, since each is valid only for the app its customer linked. The rule that follows for Linked billing, the Claude Platform OAuth beta feature through which customers pay for Claude usage themselves, is to keep a single production app for the whole time the feature is offered.